**Re-running `setup.sh` in the Sentry triage quickstart**

`setup.sh`, the provisioning script of the Sentry triage quickstart for Claude Managed Agents (`managed-agents/sentry` in anthropics/claude-quickstarts), can be run again after the first setup. A re-run does three things. It reuses the Sentry credential already in the vault, it publishes any file edits as a new agent version, and it re-pins the deployment, which is what the cron schedule fires, to that new version.